Lena left Claude Code running in a terminal on a Linux server at the office, then continued the same conversation from Claude Desktop at home. The next day, several messages were missing from it.

She had used `/resume`, which lets Claude Desktop on Amazon Bedrock continue a session saved on a Linux or macOS SSH host. The resumed session continues in the same file on the host, so messages can drop out of a conversation that is open in two places. Before resuming, she should end the session where it ran, which in a terminal means typing:

```
/exit
```

Claude Desktop shows the warning `This session may be open somewhere else` when it sees another process on the host. It doesn't always see one, so the lack of a warning didn't mean that Lena's terminal session had ended.